**Do I need to log in to Claude Code on the remote server?**

*Slightly confused: I'm starting an SSH session from Claude Desktop. Do I log in on the server first? One of my hooks calls `claude`, if that matters.*

For the session itself, no login is needed on the server, because Claude Desktop signs the SSH session in with your Claude account.

Your hook does matter, though. Only the SSH session gets that sign-in. A hook or script that runs `claude` needs you to sign in to Claude Code on the remote machine too, and so does running `claude remote-control` yourself in a shell there. That separate sign-in stays saved on the remote machine until you log out on that machine.